**About to replace the Console Admin API key behind our Activity Feed sync. Any side effects I should expect, good or bad?**

Two things are worth knowing. Your sync can resume where it stopped, because Compliance API pagination cursors are scoped to the organization and not to the key. A cursor stored before the rotation stays valid with the new key.

The replacement may also reach more than the old key did. A Console Admin API key (`sk-ant-admin01-...`) receives its Compliance API scopes at creation, and it also gets the Safety Cases scopes if the Safety Cases API is available to your organization at that moment. Delete the old key only after the sync succeeds with the new one, since deletion applies to the next request.